What one person regards as sensitive, another may find useful for Claude to remember, and Anthropic gives that as its reason for an opt-in. A user with a gluten allergy, for example, may want it taken into account when Claude suggests recipes. The option that allows this, announced August 25, 2026, is labeled "include sensitive topics in memory." Users must switch it on themselves, since the default is off, and they may switch it back off whenever they like.